**Getting a complex task done in one shot with Claude Code**

For Claude to implement a complex task in a single pass, the user's effort should go into the plan before the building starts. In Claude Code the usual sequence is to refine a plan first, then change over to auto-accept edits, at which point Claude executes. The sequence opens in plan mode, which is reached by cycling with Shift+Tab.